# Troubleshooting: `web_fetch` will not open a URL on an allowed domain

**Applies to:** the `web_fetch` tool in Claude Managed Agents (beta).

**Symptom:** The site is in the tool's `allowed_domains` list, yet the agent cannot fetch the page.

**Background:** Besides checking domains, `web_fetch` requires that the URL already appeared in the session through an accepted source, such as user message text or a web search result's address.

**Check where the URL came from.** It does not count if its only appearance is in the system prompt, the agent's configuration, a file attached to a user message, an MCP tool result, Claude's own output, or the output of `bash` or another sandbox tool. Listing the host in `allowed_domains` is configuration, so that does not count either. The fix is to send the URL in a user message.

**Check how the link was displayed.** A missing `https://` need not be the cause, since `example.com/docs` can count as written. A link shown as words, like "Contact support," is a likelier cause, because the tool cannot always open those.

**Check for async tools.** In a session with async tools, custom tools (tools your application runs) are called from scripts, not directly. A URL in such a result can count only after two steps, in order: Claude reads that the script has ended, and Claude then writes the whole URL in a message or a later script. A result marked `is_error: true` does not qualify. The path works even when the tool merely repeats input that a script built.

**Check the handoff in a multiagent session.** A URL passed along by another agent opens only if that agent received it through an accepted source. The result of a directly called custom tool is one, even where Claude wrote the text, as when the tool echoes its input.